A developer has timed caching on one Claude model and a second latency change in a separate test, and now wants to quote the total saving for both on a different model. Neither step is safe. The effects may not add up, and numbers taken on one model are merely estimates elsewhere. The total becomes reportable after that precise setup, with that model and both changes on, has been measured. In a measured latency search on a Claude API workload, this is the rule governing stacks.